**Q: Model string for Sonnet 5.5 in the Messages API?**

The model ID for Claude Sonnet 5.5 is:

```
claude-sonnet-5-5
```

A model ID is the string that tells a Messages API call which Claude model should answer, so this is the value to set as the model. The version is written with a hyphen between the two fives, even though the product name is written "5.5" with a period. The ID selects Claude Sonnet 5.5, the second model in Anthropic's Claude 5.5 family and the faster, lower-cost complement to Claude Opus 5.5.